**Q: Our code lives in Perforce. How do I stop Claude Code from editing files that haven't been opened for edit?**

Turn on Perforce-aware write protection by setting `CLAUDE_CODE_PERFORCE_MODE` to `1`:

```bash
export CLAUDE_CODE_PERFORCE_MODE=1
claude
```

The check relies on file permissions. Perforce clears the owner-write bit on synced files until `p4 edit` opens them. With this environment variable set, Claude Code's Edit, Write, and NotebookEdit tools fail when the target file lacks the owner-write bit, and the failure comes with a `p4 edit <file>` hint. The file has to be opened through Perforce before those tools can change it, which prevents Claude Code from bypassing Perforce change tracking.